To let Claude continue while a slow custom tool is still working, an application on the Claude Messages API changes how it answers the call and leaves the tool definition as it is. It returns two `tool_result` blocks for one call at different times: one now, and one when there is an outcome to report. The first is marked by setting its `status` field to `"running"`, which turns the call into an async tool call.

```json
{ "role": "user", "content": [
  { "type": "tool_result", "tool_use_id": "toolu_01", "content": "Started job 12. The tests are still running.", "status": "running" }
] }
```